Why register your own CA on an MCP tunnel on Claude Platform, a research preview feature? That CA signs the server certificate your proxy presents when Anthropic's back end starts a second TLS handshake with it. The handshake rides within the tunnel's plaintext WebSocket stream. Since the private key is held only by you, MCP requests and responses stay unreadable to the provider that transports them. This second handshake is called inner TLS.